A tool's handler, under the Go SDK's beta tool runner (`BetaToolRunner`) for the Claude API, is the function that runs when Claude calls that tool. It is also the place to deny a call. The runner always runs the tools, so the decision has to be made inside the function itself. An approval gate, meaning a check on whether the action is allowed, goes there ahead of the code that does the work, such as sending an email.